**Why `mailto` or `tel` can't be allowlisted for an MCP App**

A directory connector can't exempt `mailto`, `tel` or `sms` links from confirmation in Claude by listing those schemes, since such entries get rejected. The same happens to `http`, `https`, `file`, `data`, `javascript`, `blob`, `intent`, `android-app`, browser-extension schemes, and Windows shell schemes like `shell` and `search-ms`. All are generic, browser-internal or platform-reserved. Ownership is the test: the developer's own application must register and own any scheme given as a custom-scheme entry in **Allowed link URIs**.